When budgeting for Zero Data Retention with your own bucket on Claude's most capable models, plan for your cloud provider's normal storage bill, which covers data egress along with reads and writes. Anthropic adds no fee. API prices hold, rate limits hold, and the models behave as they otherwise would. These are the cost terms of Enterprise Frontier Safeguards (EFS), a beta open to eligible organizations.